The Website Redesign & Landing Page Design plugin, according to its listing in the Claude marketplace, works in two steps. First Claude looks at the user's page in a real browser. Then it builds a new version of that page, keeping the user's own photos, prices and colors. The listing says the result is delivered as a finished HTML page.